**An MCP resource read is addressed by a URI and has no `name` parameter, so I can skip the `Mcp-Name` header there, right?**

No. In the Model Context Protocol (MCP) Streamable HTTP transport, revision 2026-07-28, `Mcp-Name` is required on `resources/read` requests too. Despite what the header is called, on a resource read it carries the resource URI from `params.uri`. If the JSON-RPC body has `"method": "resources/read"` and `"uri": "file:///projects/myapp/config.json"` in `params`, the POST includes:

```http
Mcp-Method: resources/read
Mcp-Name: file:///projects/myapp/config.json
```

A URI that can't be safely represented as a plain ASCII header value must be sent Base64-encoded, as `=?base64?{Base64EncodedValue}?=`.